Nadia edits an independent cooking magazine online. She is happy for AI assistants to find her recipes when readers ask about them, but she would rather keep new articles out of model training. She assumes the choice is all or nothing.

With Anthropic she has a finer choice, because it runs three separate web robots. ClaudeBot collects public web content for model development. Claude-User retrieves pages at the direction of people using Claude. Claude-SearchBot supports web search. Anthropic keeps them distinct so that website owners can see which robot does what and can allow some while limiting others.

Nadia can block only the training robot in robots.txt, the crawler-rules file in her site's top-level directory, and leave the other two unblocked:

```
User-agent: ClaudeBot
Disallow: /
```

Each subdomain she wants to opt out needs the same rule.